**Moving a Claude Haiku 5.5 integration between platforms**

Porting code from the Claude API to Microsoft Foundry, to Claude Platform on AWS, or to either variant of Claude Models on Google Cloud (Google managed or Anthropic managed) leaves the model string untouched, because all of them call Claude Haiku 5.5 `claude-haiku-5-5`. A move to Amazon Bedrock does change it. There the identifier becomes `anthropic.claude-haiku-5-5`, and on Amazon Bedrock (bedrock-runtime) it gains one more prefix to become `global.anthropic.claude-haiku-5-5`.